List Bundle Domains, a beta Claude Tag endpoint of the Claude API, uses the HTTP method `GET` and is served from `https://api.anthropic.com`. Its path sits under `/v1/organizations/claude_tag`, names a single Bundle by its identifier and ends in `/domains`:

```
GET /v1/organizations/claude_tag/bundles/{bundle_id}/domains
```

The call returns the hosts that the named Bundle allows or blocks.